**A 1280 by 720 computer tool for replaying a demonstration**

A display 1280 pixels wide and 720 pixels high is what Anthropic declares when replaying a recorded workflow in the sample code of its May 13, 2026 computer and browser use article. Those two values define the coordinate space in which the model returns clicks. The tool entry reads:

```python
tools=[{
    "type": "computer_20251124",
    "name": "computer",
    "display_width_px": 1280,
    "display_height_px": 720,
}],
```

The same request sets `max_tokens=4096`, enables `betas=["computer-use-2025-11-24"]` and selects `model="claude-sonnet-4-6"`. All of these arguments are passed to `client.beta.messages.create`.